Graceful degradation in a Zoom App depends on knowing which capabilities the user's Zoom client version cannot provide. An app declares the capabilities it wants in `zoomSdk.config()`, keeps the returned object, and looks for a capability's name among the unavailable ones. According to the migration guide in the Zoom plugin's zoom-apps-sdk skill, the property to inspect is `unsupportedApis`; `newFeature` below stands for a capability the client may lack.

```javascript
const config = await zoomSdk.config({
  capabilities: ['authorize', 'getMeetingContext', 'newFeature'],
  version: '0.16'
});

if (config.unsupportedApis.includes('newFeature')) {
  // Graceful degradation
}
```